**`SELF_HOSTED_AGENT_PROXY_REDACT_QUERY_KEYS`**

`SELF_HOSTED_AGENT_PROXY_REDACT_QUERY_KEYS` names query parameters to mask in the checks that Claude Code's self-hosted Agent Proxy sends to Anthropic. On a best-effort basis, the check gets each listed parameter with the value `redacted-by-agent-proxy`. The host and the request hook, the optional executable that runs before the check, still get the real value.

```sh
SELF_HOSTED_AGENT_PROXY_REDACT_QUERY_KEYS=api_key
```

The setting doesn't apply to request paths or to the GitHub traffic the proxy relays. In a request to one of Anthropic's own hosts, the real value still reaches Anthropic or the provider that serves the site.